A frontend lead has a small helper agent that only checks spelling in UI strings. The team's long CLAUDE.md instruction files, full of build and architecture notes, are of no use to it, and he wants it to start without them.

In the Claude Agent SDK, setting the boolean `omitClaudeMd` to `true` in an `AgentDefinition` leaves the user, project and local CLAUDE.md files out of that agent's initial context. Managed policy files are an exception and still load. The field is ignored when the agent runs as the main thread agent. It requires TypeScript Agent SDK v0.3.271 or later, and the Python SDK's `AgentDefinition` has no such field.

```typescript
const agents = {
  "spell-checker": {
    description: "Checks spelling in UI strings.",
    prompt: "You report spelling mistakes.",
    tools: ["Read", "Grep"],
    omitClaudeMd: true
  }
};
```